A film archive's cataloguing script is moving between two Google Cloud offerings of Claude. It has been using the one labelled "Google managed," and the archive is switching to the one labelled "Anthropic managed." The developer wonders whether the Python install line can stay as it is.

It has to change, because the Anthropic Python SDK supports each offering through its own pip extra (an optional install named in square brackets). The `vertex` extra is for Claude Models on Google Cloud (Google managed), and the `google_cloud` extra is for Claude Models on Google Cloud (Anthropic managed).

```bash
# Before: Google managed
pip install "anthropic[vertex]"

# After: Anthropic managed
pip install "anthropic[google_cloud]"
```

The words in parentheses decide the choice. Both offerings are on Google Cloud, so the name `google_cloud` alone does not indicate the Google managed one.